Before recommending an acquisition target, a deal analyst wants to know how many angles on a single business his research tool can cover. The Specter plugin for Claude lists ten tools whose names begin with get_company:

```
get_company_profile
get_company_intelligence
get_company_competitors
get_company_acquisitions
get_company_funding_rounds
get_company_ipos
get_company_latest_revenue
get_company_latest_valuation
get_company_news_signals
get_company_investor_interest_signals
```

The names point to a profile, intelligence, competitors, acquisitions, funding rounds, IPOs, latest revenue, latest valuation, news signals and investor interest signals. Specter's marketplace listing says the plugin draws on its proprietary data and live signals, and it describes revenue and valuation figures as estimates. The analyst can ask about the target in plain English inside a Claude conversation and should treat those two figures accordingly.